A payments company with hundreds of engineers exports Claude Code usage each night, but the export stops after 20 rows. The author tried sending `page=2`, assuming numbered pages.

The Claude Code Analytics API uses stable cursor-based pagination. A cursor is an opaque token, so it is copied as is from the previous response's `next_page` field into the `page` parameter. The follow-up request repeats `starting_at`:

```bash
# First request
curl "https://api.anthropic.com/v1/organizations/usage_report/claude_code?starting_at=2025-09-08&limit=20" \
  -H "anthropic-version: 2026-10-21" \
  -H "x-api-key: $ANTHROPIC_ADMIN_KEY"

# Next request, with the cursor from next_page
curl "https://api.anthropic.com/v1/organizations/usage_report/claude_code?starting_at=2025-09-08&page=page_MjAyNS0wNS0xNFQwMDowMDowMFo=" \
  -H "anthropic-version: 2026-10-21" \
  -H "x-api-key: $ANTHROPIC_ADMIN_KEY"
```

The cursor above is an example; the export must use the value from its own response. Raising `limit`, which defaults to 20 and goes up to 1000, reduces the number of pages needed.